An internal Git server at `git.example.com:8443` that resolves to a private address has to be listed twice on a self-hosted Claude Managed Agents server. First, `git.example.com:8443` goes in `git.allowed_hostnames`. Second, the hostname alone, `git.example.com` with the port dropped, goes in the setting for private hosts. Skip that step and the server connects only to the hostname's public addresses, as it does for every other Git host. The setting is `git.private_hostnames`, and it can be set only in the settings file.